**Q: Hand-building history for a calculator call to `claude-opus-5-6`. Fine to put a status note beside the tool's output?**

Leave the note out. In the Claude Messages API, the assistant message holds the `tool_use` block, and the user message after it holds only the `tool_result`. In Python:

```python
messages = [
    {"role": "user", "content": "Calculate the sum of 1234 and 5678"},
    {"role": "assistant", "content": [
        {"type": "tool_use", "id": "toolu_123", "name": "calculator",
         "input": {"operation": "add", "a": 1234, "b": 5678}},
    ]},
    {"role": "user", "content": [
        {"type": "tool_result", "tool_use_id": "toolu_123", "content": "6912"},
    ]},
]
```

A text block placed right after the `tool_result` makes the history show user text following every tool result. Claude follows that pattern by ending its turn, which can give you an empty response with `stop_reason: "end_turn"`.